**Q: I left the audience empty on my service account's federation rule for Linked billing. Can I reuse my client assertion as the token for that rule?**

Usually not. Two audiences are in play in the Linked billing beta on Claude Platform. One is the OAuth app's **Expected audience**, shown on the **Client authentication** tab of the Claude Console; your client assertions, the short-lived JWTs sent to `auth.claude.com`, must carry exactly that value in `aud`. The other is the audience of the federation rule that lets your back end call the Claude API as the operator service account.

When the rule's audience is blank, it usually differs from the **Expected audience**. In that case a single token won't serve both purposes, and your back end needs two JWTs.